The chain-seams guide in Anthropic's Small Business plugin contains two calendar rules and states how they fit together. Its time-zone rule tells Claude to trust the offset in a timestamp, such as -04:00, over the wall-clock digits or a contradicting `timeZone` label. Its free-slot check tells Claude to read a day's actual events before proposing or booking a time. The free-slot check sits on top of the time-zone rule and does not replace it: "resolve the hour by offset first, then verify the slot is genuinely free."